A privacy team that wants to know where a data processing agreement (DPA) departs from its own negotiating positions needs the document compared with its playbook. The playbook in Anthropic's privacy-legal plugin (from claude-for-legal) holds separate positions for when the company is the processor and when it is the controller. One command works out automatically which of those roles applies and flags deviations from the team's positions:

```
/privacy-legal:dpa-review
```